**Briefing: control and safeguards in Claude Code**

**Why control matters.** In the working model that Anthropic describes, the user sets the direction and Claude Code does the work: it plans, writes code, runs tests, and opens pull requests, sometimes across several tasks at once. It brings decisions back to the user when it needs them in order to keep going. A tool that acts this widely raises the question of which actions need sign-off.

**User-set limits.** Claude Code is designed to operate inside limits that its user chooses. Permission modes, allow and deny rules, and hooks decide whether a given action runs only after approval or proceeds without it.

**Auto mode.** When Claude Code is in auto mode, safeguards examine higher-risk actions ahead of execution. Any action that the safeguards flag as risky is blocked.

**Reported testing.** A prompt injection attack tries to steer a model with instructions planted in content that it reads. Anthropic reports: "In independent evaluation, we and external red teams were not able to demonstrate a successful prompt injection attack against Claude Code in auto mode." The claim is Anthropic's, it concerns auto mode specifically, and it describes what the testers could not demonstrate in that evaluation.

**Stated caveat.** Anthropic attaches a warning directly to these statements: "Auto mode relies on classification systems and does not eliminate risk." The warning applies both to the blocking of risky actions and to the prompt injection result.